While checking a deal workbook, a due diligence accountant finds that the cash flow sheet has its own typed-in profit figure, unconnected to the income statement. He also cannot tell at a glance which rows are money coming in and which are money going out.

The datapack-builder skill, part of the Investment Banking plugin in Anthropic's financial-services GitHub repository, gives Claude three format instructions for the Cash Flow Statement tab of its Excel workbooks. First, link the tab to the income statement and balance sheet where possible. Second, show the reconciliation of net income to operating cash flow, meaning the steps from reported profit to cash generated by operations. Third, clearly label cash uses (outflows) versus sources (inflows). These instructions support one of the skill's accuracy standards, which is to confirm that cash flow ties to balance sheet changes. Links to other sheets appear in green text.